An office manager asks Claude to book room 612, and Claude passes 612 to a tool that expects a room ID. The number is only the name on the door, so the call fails. Rafael, who built the MCP server, notices that Claude has nothing to go on after "Error executing tool book_room": the ID might be wrong, the room might be taken, or the booking API might be down.

Claude can't see the code behind an MCP tool, so the error message is its only clue. Each message should state two things: what went wrong and what to do next. Rafael rewrites his:

```plaintext
No room has the ID 612. Call find_available_rooms to look up the room's ID.
```

The first sentence names the problem, and the second gives the action. Claude can now look up the real ID and book the room.